**Streaming, tool calls and structured responses in SwiftUI**

Getting Claude's output into a SwiftUI view involves streaming, tool calls and structured responses, and an Apple developer can leave all three to a package. According to Anthropic's post of June 8, 2026, they are handled by its Swift package that adds Claude support to the Foundation Models framework, Apple's framework for using models natively from Swift.